After a fresh install of Anthropic's legal-clinic plugin for law school clinics, or when the clinic context file CLAUDE.md still contains placeholders, the setup interview is due. It can also be run later, with `--redo` to go through setup again or with `--check-integrations` to re-check the clinic's integrations. All four situations call for the same skill in the claude-for-legal repository, cold-start-interview, invoked as `/legal-clinic:cold-start-interview`.